Halfway through a long cleanup job, a data engineer decides that his agent should stop being able to delete records, and he doesn't want to restart the session.

The TypeScript Agent SDK can change or lift the tool policies of an in-process MCP server while the session runs. He passes the server's config, with a new `tools` value, to `setMcpServers()`. For `records`, the server returned by `createSdkMcpServer()`, the config is:

```typescript
const updatedRecords = {
  ...records,
  tools: [{ name: "delete_record", permission_policy: "always_deny" as const }]
};
```

The new value takes effect from Claude's next call to that server's tools. The policy list requires Agent SDK v0.3.301 or later and Claude Code v2.1.301 or later.

One mistake is costly: the same call must also include his other in-process servers and any server that an earlier `setMcpServers()` call added. Those left out are disconnected.